**Q: I keep seeing "auto-allow" and "auto mode" in Claude Code. Two names for the same setting, right?**

They're separate settings of different kinds. Auto-allow is a sandbox mode. It belongs to Bash sandboxing, shows up in the `/sandbox` panel as **Sandbox commands, with auto-allow**, and has Claude Code approve most sandboxed Bash commands so you see fewer prompts. Auto mode is a permission mode, and in it a classifier reviews Claude's actions. The two can interact, and how depends on your version. In Claude Code v2.1.345 and later, auto-allow doesn't approve commands in auto mode. On earlier versions, commands approved by auto-allow can skip the classifier.